A warehouse supervisor emails Hana, the HR admin at a furniture maker, saying his last pay looked different from the one before. Hana wants to look at past pay runs and his individual statement, and her company uses Justworks.

Four payroll tools come with the Justworks Official MCP Server, the Claude marketplace listing that connects a Justworks account to Claude. They are list_payrolls, list_paystubs_by_payroll_id, get_paystub_by_id and list_fees_by_payroll_id. The names show how they are organized: one lists payrolls, two list paystubs or fees by a payroll's ID, and one gets a single paystub by its own ID. Payroll history and paystubs are both among the data that the listing says HR admins can access. With her Justworks account connected, Hana can put her question about the supervisor's pay to Claude in plain language.